Two organizations on different usage tiers, one on Build and one on Scale, would see an identical label if both opened the Rate limits page in the Claude Console. That holds for all organizations using Claude Models on Google Cloud (Anthropic managed), so the label can't be used to identify a tier. The badge in question always says **Custom tier**.